Beatriz is a novelist who has pasted chapter after chapter into one Claude chat over several weeks. The conversation is now running out of room, and waiting until the next morning changes nothing. She has met a length limit, which is different from a usage limit that resets with time. Length limits relate to Claude's context window, the amount of information Claude can work with in a single chat. The window acts as Claude's working memory and determines how much content it can process and remember at once. Since the constraint concerns what one chat holds, a reset of her message allowance doesn't address it. The size of the context window depends on the model, so Beatriz should check which Claude model she is using.